Step 1 of tax-prep, a skill in Anthropic's small-business plugin, is "Books first." It runs the month-end-prep skill over the periods that the tax work depends on: year-to-date through the last completed quarter in `quarterly` mode, or the full tax year in `1099` mode. The step outputs reconciled YTD net income, reconciled vendor and contractor payment detail, and a list of anything still unresolved.